`/bundles` is the path for bundles in the Claude Tag API, which is in beta for Claude Enterprise organizations. A bundle holds what Claude needs and is attached to Slack channels or workspaces. `GET /bundles` lists them, and `POST /bundles` creates one. `GET /bundles/{bundle_id}` reads a bundle's name, description and instructions, and `POST /bundles/{bundle_id}` changes any of the three. Each path follows `https://api.anthropic.com/v1/organizations/claude_tag`. Deleting a bundle is done in claude.ai rather than with these endpoints.